# Note to a new teammate: why our Security posture totals never match exactly

You asked why the figures we derive from the Compliance API differ from the Security posture page, which rates an organization's security controls. We call `GET /v1/compliance/organizations/{organization_id}/security_posture`, and it returns a `controls` array with no score and no counts, overall or per group. Every number in our report is one we compute.

The page's summary line has two numbers. We rebuild the first from entries whose `rating` is `passed`. The second, the total, takes entries rated `passed`, `failed` or `not_attested`, minus those with `status` `attestation_not_enabled`. Nobody can attest to those controls, so the page labels them Descriptive and skips them despite their `not_attested` rating. Anything rated `descriptive` belongs in neither number. Still scan those entries for `not_evaluated`, since that status marks a control that could not be read.

Correct arithmetic can still leave a gap. One cause is that the response drops some controls that the page counts, without naming them, so both of our numbers can run low. Never fill the gap by assuming a missing control passed. We compare `id` values with earlier responses for the same organization, which catches a control that used to be listed, though a control that was never listed stays invisible to that check.

Timing is another cause. Each API request evaluates all controls afresh, and so does each page load. A setting may change between the two, or be readable for only one of them.

Finally, please don't try to copy the page's product groups. The response's only grouping field is `section`, and the page does not form its groups from sections alone. A per-`section` breakdown is valid, but its rows differ from the page's.